Reporters at a regional newspaper keep Claude Desktop open all day, and Sofia, the newsroom's Mac administrator, had planned to push a fresh installer at noon. She is deploying the `.pkg` of version 7.37095.0 or later over earlier installs in the paper's third-party (3P) deployment, so that standard accounts update without an administrator prompt.

Noon is a poor choice. The Claude Desktop `.pkg` should be deployed over an earlier install while Claude Desktop isn't running, so Sofia should pick a time when the app is closed and send the package through her MDM (mobile device management) tool.

If an install does land on an open app on macOS, new windows and some features may fail even while the open window still works. Those reporters should soon quit and reopen Claude Desktop, or click **Relaunch to update** where it shows.